**Fountain's AI assistant and HR support tickets**

The Claude-powered AI assistant from Fountain, a frontline workforce management platform, was followed by fewer HR support tickets at one customer. That customer reported a 30% drop in tickets after enabling the assistant. Anthropic's case study on Fountain records the figure as the customer's own report.